Looking for where Claude's `ant` CLI put your sign-in? Search by profile name, since each sign-in is stored under a profile. The credentials are written on each sign-in to `credentials/<profile>.json`. A profile's very first sign-in additionally produces `configs/<profile>.json`. For a profile called `default`, that gives `credentials/default.json` and `configs/default.json`. The directory that the CLI keeps this data under has a default path that differs between operating systems, and it is referred to as `$ANTHROPIC_CONFIG_DIR`.